**Q: A posting profile in our Arfiti setup looks wrong, and I suspect a fiscal period too. Which part of the Claude plugin deals with setup issues like these?**

That is the job of arfiti-configuration, a skill in the Arfiti plugin listed in the Claude marketplace. According to the listing, it resolves one accounting-configuration problem in Arfiti through the MCP tools, the tools provided by the Arfiti connector. Both of your cases fall within the areas it names: accounts, posting profiles, transaction-type posting links, fiscal periods, payment terms and tax codes, among others. The skill is described around a single problem, and you have described two: the posting profile and the fiscal period.